Two items sit on Rafael's to-do list for his migration agent. He wants to define a helper agent that specializes in checking tests, and he wants his own logging code to run at certain moments of the session. So far he has faked both with extra scripts wrapped around the main loop.

Each need has its own option in the Claude Agent SDK. The helper is a subagent, and subagent definitions go in the `agents` option. The logging code is a hook, a callback that runs at a lifecycle point, and those callbacks go in the `hooks` option.

Rafael maintains both a TypeScript and a Python build, and neither name changes between them: `agents` and `hooks` are spelled identically on `Options` and `ClaudeAgentOptions`. Settings files such as `.claude/settings.json` can hold hooks too.